Whichever major way a person interacts with AI, the same four competencies are in play: deciding what work to do with it (Delegation), communicating with it (Description), evaluating its outputs and behaviors (Discernment), and collaborating responsibly (Diligence). The AI Fluency Framework, taught in Claude Academy's course "AI Fluency: Framework and Foundations", counts three such ways of interacting and calls them Automation, Augmentation, and Agency.